**Museum labels as citable units in a Python request to Claude**

A museum guide app wants answers that point to individual exhibit labels. Each label becomes one text block, a background remark goes where it will not be cited from (`context`), and the visitor's question follows in its own text block. In the Claude Messages API, this arrangement is a custom content `document` block sent through the Python SDK's `client.messages.create`.

```python
client = anthropic.Anthropic()
labels = ["Room 1: bronze tools.", "Room 2: woven baskets."]

response = client.messages.create(
    model="claude-opus-5-6",
    max_tokens=1024,
    messages=[
        {
            "role": "user",
            "content": [
                {
                    "type": "document",
                    "source": {
                        "type": "content",
                        "content": [{"type": "text", "text": t} for t in labels],
                    },
                    "title": "Exhibit Labels",
                    "context": "Labels from the ground floor",
                    "citations": {"enabled": True},
                },
                {"type": "text", "text": "Where are the baskets?"},
            ],
        }
    ],
)
```